**Q: I tried to delete a Cowork task in Claude Desktop, got an error, and the task is still sitting there. Is it stuck for good? And is deleting a Dispatch chat any different?**

It isn't stuck. Claude Desktop v4.29.0 (2026-10-27) changed Cowork so that, when a deletion can't be completed, the task is kept with an error and you can try again. A Dispatch chat behaves the same way when its deletion can't be completed: it stays, shows an error, and can be retried. There is one addition for Dispatch chats. Deleting one also removes earlier copies of that chat on the same computer.